Claude for PowerPoint, the add-in that builds, edits and reads slide decks with Claude, comes with a usage guideline about data. Users who work with sensitive or regulated content should follow their organization's data handling policies. The add-in can take in material from uploaded files and from connectors, which are integrations with tools like Google Drive, Notion or Confluence.